Reusing random values from an earlier login is not how Sign in with Claude works; every sign-in in this Claude Platform beta gets fresh ones, saved against the browser session. One is compared when the callback comes back (Step 2), another travels with the code exchange (Step 3), and the third is compared during ID token validation (Step 4). In that order, they are `state`, the PKCE code verifier, and `nonce`.